**Q: Why would my hooks stop Claude Code from updating an artifact? I got a refusal about "a hook is configured for file edits."**

Claude attempted a one-step update, which is a small change to the artifact's file included in the publish itself. Claude Code doesn't allow those while the session has a `PreToolUse` hook or a mod on `Edit` or `Write`. The Artifact tool result reads:

```text
Refusing to apply edits to <path>: a hook is configured for file edits in this session, so a publish can't apply edits here. Edit the file, then publish it without edits. Nothing was published.
```

No publish happened and your file is unchanged. Claude can still update the artifact in two steps by editing the file first and publishing it afterward.